Code that expects a chart from a Model Context Protocol (MCP) tool may find a short sentence there instead, saying an image was left out. With the beta MCP connector in the Messages API, this is how an image the API dropped shows up: the response goes on, and Claude receives the same substitute. Since the phrasing may differ in the future, the dependable test is the block's `type` field, which reads `text` for the placeholder and `image` for a real picture.